**Decision guide: where career context belongs in Claude**

Career planning runs over many conversations, and Claude has several features that supply context. The right one depends on what kind of context it is.

**Your resume sits in Google Drive.** Toggle on the Google Drive integration. With it on, Claude reads the resume directly from Drive, which removes the step of uploading a PDF.

**You have files that every career conversation needs.** Create a Project and upload them once to its Project Knowledge, the place where a Project keeps its files. A resume, an action tracker (the plan of what to do next) and a skills log (the record of finished work) are good candidates. Each conversation in that Project has access to them automatically, so nothing needs to be uploaded or explained a second time.

**You want Claude to respond in a particular way.** Write project instructions. They shape how Claude engages with your questions, and they cover every chat in that Project, so you describe the conversational partner you want only once. One option is a career counselor: Claude asks clarifying questions when you voice doubts and helps you weigh trade-offs when you propose an idea.

**Your priorities emerge through discussion.** Claude's Memory feature covers this case. It lets Claude learn from your conversations within a Project and remember career priorities, target roles and preferences, so later discussions build on earlier ones.

These features can be combined in one career Project, with documents in Project Knowledge, the counseling style in the instructions, and preferences carried along by Memory.